**Most of our code is legacy. I assume Qodo's plans only concern freshly generated code?**

Qodo stated a broader plan. In Anthropic's customer story, Product Manager Avishay Bikowsky said: "Our focus moving forward is expanding how we ensure code quality—not just in newly generated code, but across the entire codebase, including legacy and existing systems." The story also listed future opportunities that Qodo saw for using Claude: continuous validation of architectural patterns, automated refactoring at scale and proactive detection of quality risks before they reach production. These were presented as future opportunities rather than as shipped features.